Claude Sonnet 4.6, Claude Opus 4.7, and Claude Mythos 5 were listed in the November 3, 2026 Claude Platform release notes as models whose generated text carried Anthropic's text watermark. Coverage applied on the platforms named in the article "How Claude marks AI-generated content". One exception was stated, and only for Claude Sonnet 4.6: text from a request with a non-default `temperature`, `top_p`, or `top_k` might not carry the watermark.